Consider a job that calls the Compliance API's Security posture endpoint (`GET /v1/compliance/organizations/{organization_id}/security_posture`) with a valid parent organization key, the right scope, a valid `anthropic-version` header, and no query parameter. It gets a 503 with the error code `posture_evaluation_failed`, waits for `retry-after`, and succeeds on the retry. Both attempts cleared the key, scope, and version checks, and recording does not depend on success. The job therefore leaves two `compliance_api_accessed` activities. A single-organization key on Claude Enterprise follows the same rule.